The Intent-to-Treat (ITT) population, as Anthropic's clinical-trial-protocol skill in the anthropics/healthcare repository defines it, consists of all randomized participants. Each is analyzed according to treatment assignment as randomized, regardless of the treatment actually received, and there are no exclusions. The skill makes ITT the primary population for efficacy analyses and describes it as a conservative approach that preserves randomization.